Lotte Homeshopping's results with Moni, its Claude-powered AI assistant for partner suppliers, appear in Anthropic's "The Enterprise AI Transformation Guide for Retail." The guide reports a 30-40% reduction in quality assurance (QA) delays for the Korean home shopping operator. It also lists reduced product launch timelines across categories and 24/7 partner support with increased satisfaction scores.